**Q: I assumed every Claude Academy course gives you a badge at the end. I want one for the pK-12 trainer course. How many hours do I have to put in?**

You won't get a badge from this one. AI Fluency for pK-12 Train the Trainer, the Claude Academy course that prepares pK–12 educators to lead AI fluency training for their colleagues, awards no completion badge. The time commitment is also smaller than you expect: the course takes 45 minutes. What you take away from it is a ready-to-run workshop kit and the knowledge of how to use it in a session of your own.